Commuters use a bedtime-story app on the train home to prepare tales for their children, and tunnels regularly cut the story short. The app runs on `claude-opus-5-6` with the Python SDK.

On Claude 4.6 and later models, an interrupted stream is recovered with a new Messages API request. It adds a user message that contains the text received so far and tells Claude to keep going:

```python
continuation = {
    "role": "user",
    "content": f"Your previous response was interrupted and ended with {partial}. Continue from where you left off.",
}

with client.messages.stream(
    model="claude-opus-5-6",
    max_tokens=1024,
    messages=original_messages + [continuation],
) as stream:
    for text in stream.text_stream:
        print(text, end="", flush=True)
```

Here `partial` is the saved story text, and the rest streams from the break. This method is not for streams with structured outputs or strict tools. Those are thrown away and the request is sent again.